**`attributes` on a federation rule**

`attributes` is an optional parameter of the beta Claude API endpoint `POST /v1/organizations/federation_rules`. It is a map of CEL expressions in the form `{name: expr}`, meant to extract named values from the claims of a JWT. The feature is not yet supported. A request with any non-empty `attributes` value is rejected with a 400 error, and the field is always null on the returned rule.